To choose where designed binders should attach to PD-L1, the Binder Gauntlet sample (anthropics/life-sciences) looks at the PD-1 footprint, the area that the receptor covers. It also needs a positive control made from the natural partner, and a PD-1 chain serves for that. A single 2.45 Å X-ray structure of the human PD-1 and PD-L1 complex provides both, with a PD-L1 chain that spans the IgV construct in UniProt numbering. The structure is PDB entry 4ZQK.